**I set `max_tokens=16000` on my Claude agent. That caps the whole run of tool calls, right?**

No. In the Messages API, `max_tokens` applies to each request separately, so it doesn't bound the loop. Every time you return a tool result you make a new request, and that request has its own limit. A value of 16000 limits one request's output and leaves the total across the loop open.

This matters with interleaved thinking, where Claude can reason again after each tool result and each round is billed as output. If you want Claude to work toward an amount for the turn as a whole, use a task budget. A task budget gives Claude a target for the turn, while `max_tokens` remains the per-request limit.